**Q: Ranking task, structured outputs, Claude Sonnet 5.5. The schema is right and the rankings are off. What are my levers?**

You have two, and both require adaptive thinking rather than the `between_tools` setting.

The first is a prompt change. Put this line at the very end of your system prompt, and Claude Sonnet 5.5 will more often think before it answers:

```text
Think the problem through before you answer.
```

The second is a setting. Run the request at `xhigh` effort, which gives the highest accuracy on multi-step tasks like ranking even when that line is absent. It uses more output tokens than `high` does.

Both work for the same reason. Structured outputs limit the response text to schema-matching JSON, so the model can only work out the ranking in its thinking.